**Q: Before archiving the retired beta MCP tunnel, which tokens must I revoke? I can't find any listed.**

None. An old Claude Enterprise tunnel marked "This is a beta tunnel" has no connect tokens or setup tokens to revoke ahead of archiving.

What does need to come first is stopping the old install. After that, ask the Owner to open the tunnel that has the old domain in claude.ai, open its three-dot menu, and select **Archive**. Have them confirm the domain before selecting it, because archiving is permanent and the replacement tunnel is the one with the new domain. Deleting the old install's credentials, the Helm Secret or the Docker Compose `data/` directory, follows as the final step.